**Cleanup day: one of our Managed Agents environments still has sessions pointing at it, so deleting it is off the table. Is there anything in between keeping it and deleting it?**

There is: archive it. Claude Managed Agents allows an environment to be deleted only when no sessions reference it, and archiving is the option for one that is still in use. In the PHP SDK the call sits on the beta client and takes the environment's ID:

```php
$client->beta->environments->archive($environment->id);
```

Two things follow from that call. The environment turns read-only, and the sessions that already use it carry on running. Deletion through `$client->beta->environments->delete($environment->id)` remains a separate operation with its own condition, namely that no session references the environment.